At an airport lost-and-found desk, a traveler reports a "navy rucksack" while staff logged a "dark blue backpack." The matching tool compares words, finds none in common, and misses the item. Its developer has been growing a synonym list by hand.

Text embeddings address this gap. An embedding is a numerical representation of a piece of text, and it makes semantic similarity (closeness in meaning) something a program can measure. The developer embeds each traveler report and each staff log entry, then looks for the entries most similar to the report.

That is a search task, one of several that embeddings support. Recommendations and anomaly detection are others, so the desk could also use them to spot a log entry unlike the rest. Since Anthropic has no embedding model of its own, a Claude Platform developer gets embeddings from an outside provider such as Voyage AI by MongoDB.